**Q: When data-context-extractor extends my existing skill, it just drops in a new reference file and leaves SKILL.md alone, right?**

No, SKILL.md gets edited too. In the data-context-extractor skill, part of the data plugin in Anthropic's anthropics/knowledge-work-plugins repository, Iteration Mode (the mode that improves an existing skill) ends with Step 4, "Update and Repackage". That step tells Claude to do four things in order:

1. Add the new reference file.
2. Update the "Knowledge Base Navigation" section of SKILL.md so that it includes the new domain.
3. Repackage the skill.
4. Present the updated skill to the user.

Adding the file is therefore only the first action, and the SKILL.md navigation changes right after it.